**Q: If I overwrite my Okta token file while a terminal session is open, will the `ant` CLI notice? I figured it loads the token once and I'd have to start over.**

A: It notices. The `ant` CLI rereads the file that `ANTHROPIC_IDENTITY_TOKEN_FILE` points to on each Workload Identity Federation exchange, the step where your Okta JWT is traded for a short-lived Anthropic access token. Whatever the file holds at that moment is the token used.

Keeping the contents current is up to you, because Okta doesn't deliver tokens into your environment. For a long-running shell, refresh the file on a timer: request a new token from Okta's `/v1/token` endpoint and write it to the path named by `ANTHROPIC_IDENTITY_TOKEN_FILE`.